When a request to register a KMS key with the Claude API succeeds, the status is 200 and the body reports the new config. It gives an identifier (`id`, like `ekey_01SDCCSbTxrXDpWc1phhtcfK`, though Claude Platform on AWS may use an AWS KMS key's ARN), whether a workspace uses the key (`attachment`), two timestamps (`created_at`, `updated_at`), a label (`display_name`), the data residency geo (`geo`), the provider details (`provider_config`) and any bound customer profile (`user_profile_id`). Create External Key marks this object with `"type": "external_key"`.